Small businesses already rely on a set of everyday software tools, and Anthropic built a package that meets them inside those tools. It combines two things: connectors to that software and workflows that come ready to run. The Claude changelog announced this package as available under the name Claude for Small Business.